The footnote panel of a museum's collection assistant stays empty. It runs on Managed Agents, and its custom tool returns catalogue entries as `search_result` blocks, each holding text with a source and title. The developer has confirmed that every block contains `"citations": { "enabled": true }` and suspects a parsing bug in his event handler.

His parser is not at fault. In Managed Agents on Claude Platform, `agent.message` events come without citations, whatever that setting says. He should still leave `enabled` at `true`, because Managed Agents expects the `citations` field on each block.

If footnotes are essential to the product, the Messages API fits the answering step. There he can send the same `search_result` blocks in a tool result or directly in a user message. With citations enabled, Claude attaches references to the text blocks that draw on an entry, each carrying the source and title he supplied.